A product manager at a company on the Team plan had a habit of keeping five chats open for one piece of work: one for background research, one for a draft document, one for a script, and so on. She wanted to know whether she could stop juggling them and keep the whole job in a single place.

The redesigned Claude projects experience addresses this. On November 30, 2026, Anthropic announced that it is in beta on the Team and Enterprise plans. Each project gives the user one conversation for work that would otherwise be spread across several chats, and that work can range from research and documents to code. Anthropic's summary of the idea is "Start one conversation, and Claude runs the work in parallel threads." The feature was in beta at the time of the announcement.